Claude API version `2026-10-21` was released on October 21, 2026, along with client releases that send it by default:

- Python SDK 2.0.0
- TypeScript SDK 1.0.0
- C# SDK 13.0.0
- Go SDK 2.0.0
- Java SDK 3.0.0
- PHP SDK 1.0.0
- Ruby SDK 2.0.0
- `ant` CLI 2.0.0

The guide "Migrating to API version 2026-10-21" shows how to upgrade.